Remote MCP, the connector that Remote's Claude marketplace listing offers for linking AI tools to its global employment infrastructure, includes four payroll tools. They are `get_payroll_calendar`, `list_employee_payslip_files`, `get_payslip_breakdown` and `list_employee_payroll_outputs`. Payroll is one of the areas of global employment that the listing says Remote operates, alongside contracts, compliance, legal entities, org structure and time off.